**MCP Tunnels teardown**

Teardown is the procedure for decommissioning a tunnel in MCP Tunnels, the private beta feature that connects Claude to MCP servers in a private network. It has four steps, done in this order:

1. Get the tunnel ID.
2. Stop the deployment.
3. Archive the tunnel through the Tunnels API.
4. Remove the stored credentials.

The command for step 1 depends on the deployment type:

```shell
# Helm
TUNNEL_ID=$(kubectl get secret mcp-tunnel -n mcp-tunnel \
  -o jsonpath='{.data.tunnel-id}' | base64 -d)

# Docker Compose
TUNNEL_ID=$(sudo cat tunnel-data/tunnel-id)
```